The meeting lifecycle examples in the Zoom plugin for Claude (anthropics/knowledge-work-plugins, rest-api skill) list three prerequisites. The first is a Server-to-Server OAuth token. The second is a set of scopes, with `meeting:write` and `meeting:read` named as the minimum. The third is the base URL that the requests are sent to:

```
https://api.zoom.us/v2
```

Endpoint paths in the examples, such as `/users/me/meetings`, are appended to that address.